An environmental researcher passes river sensor readings through a series of cleaning and summarizing steps. He wants an interactive page where the steps appear as connected stages, because colored code would not show him how one leads to the next.

The Playground plugin for Claude Code makes playgrounds, self-contained HTML files with controls, a live preview and a copyable prompt. Its data-explorer template allows the formatted output area to hold either syntax-highlighted code or a visual diagram.

For pipeline-style playgrounds, the template says to render a flow diagram. The flow can run horizontally or vertically, and it is built from positioned divs with arrow connectors. One of the template's example topics is a data transformation pipeline with the stages source → filter → map → aggregate → output. In his playground, stages like those would be laid out across or down the preview and linked by arrows.